**Q: So I've got part of my repo in a Claude project through the GitHub option, and I asked about our retry logic. The answer was okay but kind of fuzzy in places. What do people normally do at this point?**

Ask a follow-up question. For repository content added to a project through Claude's GitHub integration, one of the recommended habits is to iterate and refine, which means asking further questions whenever Claude's initial response needs clarification. In your case, you might follow the first answer with something narrower, such as "What happens when the retry logic gives up?" Keep the follow-ups to things that depend on the code you added. The integration retrieves file names, file contents, and branch content, but not commit history, pull requests, issues, or repository metadata.